**The `commands/` directory in plugin-dev's command examples**

The `commands/` directory is where each slash command lives in the Claude Code plugin examples of the plugin-dev command-development skill (Anthropic's claude-plugins-official repository). A command is one Markdown file, such as `commands/analyze.md`. It starts with YAML frontmatter, a block of settings between two `---` lines, and the prompt text follows. Fields used in the examples include `description`, `argument-hint`, `allowed-tools` and `model`. The frontmatter of `commands/full-audit.md` carries all four:

```markdown
---
description: Complete code audit using plugin suite
argument-hint: [directory]
allowed-tools: Bash(*)
model: sonnet
---
```